`session.deleted` in Claude Managed Agents webhooks (beta) reports that a session was permanently deleted, and it is an exception to the usual practice of following a webhook with a `GET` call. No object remains to retrieve, so the event itself counts as final. The same holds for `vault.deleted`, `vault_credential.deleted`, `agent.deleted`, `deployment.deleted` and `environment.deleted`.